The file at https://claude.com/.well-known/sail publishes the IP addresses that Anthropic-hosted agentic browsers send traffic from. These are the browsers that some Claude products, including Claude Duet, use to complete tasks at a user's direction. Within the file, the relevant addresses are listed under Claude-Agent. The list is not permanent, and the addresses may change over time.